An escape room's puzzle design tool closes its connection as soon as the agent says something or reports a problem. Designers see "Working on room two" and nothing after it.

Neither event ends a turn in a Claude Managed Agents session created with async tools (`async_tools={"type": "enabled"}`). There the agent writes scripts that call its tools, and those scripts can stay open after an error. A Python client prints `event.error.message` for `session.error`, prints the `text` content blocks of `agent.message`, and reads on.

```python
if event.type == "agent.message":
    for block in event.content:
        if block.type == "text":
            print(block.text)
elif event.type == "session.error":
    print(f"Session error: {event.error.message}")
elif event.type == "session.status_idle":
    if event.stop_details:
        print(f"Stopped early: {event.stop_details.type}")
```

An early stop, such as a refusal, shows up in `stop_details.type` on the idle event. The turn is over at an idle whose `stop_reason.type` isn't `requires_action`, or at `session.status_terminated`.